Every month, an IT operations manager at a manufacturer exports a list of Claude Enterprise accounts and matches it by hand against the company directory and laptop records. He still cannot say with confidence who has access or which powerful accounts are risky.

Rapid7 Surface Command does that matching. It uses the Claude Compliance API, which security platforms build on to monitor Claude, to bring Claude Enterprise organizations, users, roles, groups, and settings into its unified asset and identity inventory. Each Claude account is correlated with identity provider, endpoint, and cloud data, showing who has access to Claude and where privileged access creates risk.

The Primary Owner must enable the Compliance API from Organization settings > API. A key created by the Primary Owner can cover every linked organization, while an Owner's key is limited to that Owner's organization. The Rapid7 setup guide covers the connection.